A recipe app uses the Claude API to rewrite cooking instructions for beginners. To evaluate the rewrites, the developer shows a grading model two texts headed "Human editor's version" and "Model's version" and asks it to compare them.

Those headings invite label deference, in which an LLM judge (a model used to score outputs) defers to the name attached to a response. Claude Platform's eval guidance says not to tell the judge which response is the "reference", "baseline" or "human" one.

The developer should remove the headings and present the texts under neutral names such as A and B, keeping the record of which is which in the eval's own code, out of the judge's input. The same rule applies later when comparing two prompts for the app: the current production prompt's output should not be introduced to the judge as the baseline.